"Can we keep going through our cloud provider?" asks the lead of a language-learning app whose Rust backend calls Claude through a cloud platform client. The team wants to add a persistent Claude agent that builds practice exercises, and it needs to know whether its client supports that before planning the work.

The feature is Claude Managed Agents, which is in beta. In the Rust SDK (the `anthropic` crate), its methods sit under `client.beta()`, for example `client.beta().agents()` and `client.beta().environments()`. Not every cloud platform client exposes them. Only two do:

- `platforms::aws`
- `platforms::google_cloud`

The check is to see which module the app's client comes from. A client from either of those two modules can create agents and environments through `client.beta()`, and the methods add the beta header themselves. A client from any other cloud platform module in the crate does not have the Managed Agents methods.